The portal's occupancy calendar and the storefront's count of remaining rooms draw on the same fixture in ACME Travel, the travel demo of Anthropic's anthropics/commerce-agents repository: `merchant_occupancy.json`. Three other files serve the portal, namely `merchant_metrics.json`, `merchant_campaigns.json` and `merchant_messages.json`. Five serve the storefront: `catalog.json`, `users.json`, `orders.json`, `policies.json` and `memory-seed.json`.